The grants passed to `--allow-tools` are not always the outer limit of what gets approved when Claude Code evaluates a plugin with `claude plugin eval` (v2.1.269 or later). A call that exceeds a grant can still be allowed, provided Claude Code's built-in guard doesn't block it. What makes this possible is a mod included in the plugin under test.